An output ceiling of 32K tokens marks the oldest Opus models, which also have 200K tokens of context and cost $15 / $75 per million input / output tokens; these are Claude Opus 4 and Opus 4.1, retired except on certain cloud platforms. A 64K ceiling with the same 200K context belongs to Claude Opus 4.5. The 128K ceiling, paired with 1M tokens of context, arrives with Claude Opus 4.6 and continues through Opus 4.7, 4.8, 5, 5.5 and 5.6.